**The agent went past the number it was given**

A developer at a bike-sharing operator gave a station-rebalancing analysis agent a token allowance through the Claude API, then found a run in the logs that spent more than the allowance. It looked like a bug.

A task budget (beta, not available on every current Claude model) is advisory. The model sees the figure and paces itself, but the budget only steers and does not halt anything. How closely the model keeps to it has to be verified on the workload itself, so the developer should run representative tasks and compare actual token spend with the budget.

If the work runs in Managed Agents and must stop at a fixed amount, the session budget is the control for that, because it is a hard dollar stop. Its amount is given in cents, so "500" means $5. It caps damage without lowering per-task cost.